**Tines 3B**

Tines 3B is described in its Claude marketplace listing as "an AI-native platform for building agents, apps, and automations." The listing offers a connector that links Claude to a user's 3B tenant. Through that connector, the agents, apps, and automations that 3B is meant for can be created, tested, and shipped from inside a Claude conversation.